An amateur astronomy club's volunteer developer has run dozens of spending-capped test jobs for an agent that tidies observation logs. While writing handover notes for the next volunteer, she assumes that finished jobs leave nothing behind and plans no cleanup step.

That assumption is wrong for Claude Managed Agents (beta), session budgets included. Sessions are stateful resources, and their transcripts persist until you delete them, so the notes should say that clearing out old test runs means deleting them.

For the same reason, Managed Agents is not eligible for zero data retention (ZDR), with one exception: self-hosted Managed Agents under Legacy ZDR. It is also not eligible for HIPAA, and that status applies to all Managed Agents sub-features. These data-handling terms cover the endpoints `/v1/agents`, `/v1/sessions` and `/v1/environments`. Putting a dollar cap on a session limits its spend and leaves these terms as they are.